**Q: Is there a write-up of how startups actually use Claude Code day to day? Who wrote it, and what is it based on?**

Yes. "The Claude Code guide for startups," written by Michael Segner and dated August 20, 2026, appeared on claude.com. It presented five operating principles for how fast-growing startups use Claude Code, an agentic coding tool, to ship. The principles were drawn from interviews with more than a dozen companies, which were asked how they use agentic coding tools to build products and scale. According to the guide, these startups were shipping like organizations ten times their size. The first two principles are "Everyone ships" and "Automate the tedium."